**Worked example: refining a UMAP in Claude Science**

Suppose a biologist opens Claude Science, Anthropic's agentic research app, and asks for a UMAP plot of a dataset.

The agent loads the data once into a persistent Python or R kernel. Variables, dataframes and loaded models then stay in memory for the whole analysis, so later steps explore the data without reloading it. When the UMAP is drawn, the figure goes back into the agent's context, as every generated figure does. This lets the agent run QC on its own output, for instance by spotting an outlier cluster and filtering it before moving on.

Next the biologist wants a different look. She can click directly on the figure to drop an annotation, or ask in plain language for the gridlines to be dropped and a colorblind-safe palette to be used. The agent reads the exact code behind the figure and edits that code instead of regenerating something that looks roughly right.

Each version is saved with its provenance intact. In Claude Science, figures, tables, reports and notebooks are first-class objects with four layers of history: a human-readable description of what was done, the exact reproducible code, the conversation and reasoning that led there, and a snapshot of every package and version used.

If she wants to compare two approaches, she can fork the session from any point and explore both in parallel without losing the original thread.

Meanwhile a separate reviewer agent has been reading the transcript. Any claim that it cannot trace to evidence is flagged inline at the suspect sentence, and the primary agent fixes it before finishing. The reviewer runs every session by default, and she can also trigger it manually at any point.